To extend a Business Associate Agreement (BAA) with Anthropic to the Claude Code and Cowork sessions that members run on their own computers in local mode, a Claude Enterprise organization has one more step after activating HIPAA compliance and accepting the BAA. Its Primary Owner must apply an organization setting to Claude Code (local mode) and Cowork (local mode). That setting is called the HIPAA configuration.